Step zero of any Claude Managed Agents project is making sure an agent exists. A developer who tries to begin with a session has nothing to put in its `agent` field, which must reference an agent created earlier:

```
agent: "agent_abc123"
```

That ID comes from `POST /v1/agents`. The same request is where the choice of model, the system prompt, the tools, the MCP servers and the skills are set, through the top-level fields `model`, `system`, `tools`, `mcp_servers` and `skills`.